**Two hook numbers for self-hosted runners: 108 and 4**

To end a session's start immediately, with no attempt on other runners, a checkout hook on a Claude Code self-hosted runner exits with status 108. That behavior dates from release 2.1.330. In the same release, up to 4 hooks of another kind began running side by side per orchestrator by default, since a new one now starts while earlier ones still run. These are the `spawn-runner` hooks, and their limit is `--hook-concurrency`. A value of 1 is the setting for hooks that can't run beside another.